A consultant reviewing code for Anthropic's PHP library has drafted a long list of suggestions: verify what the server sent back, confirm argument types, validate input locally, and stop applications from mishandling their own keys. Before posting, he compares the list with REVIEW.md in anthropics/anthropic-sdk-php.

Most of it should be deleted. REVIEW.md says not to report a missing runtime check of an API response, a missing runtime type check of input the caller's types cover, or missing client-side validation, and not to suggest one as an idiom or for robustness. Two exceptions remain reportable: a value that decides a security or permission question, and a read into an error body that may not be an object, where that read would otherwise throw (the fields read still pass through as-is). What an application can do to its own process, credentials or telemetry is also not reported.